Plan type makes no difference when a Claude Enterprise organization wants engagement and adoption data, because all Enterprise plans have it. Spending figures are where plans diverge. A seat-based plan sees only usage credits reflected, whereas a usage-based plan gets per-user and organization-level token usage and cost over time. These rules describe the cost and usage endpoints of the Claude Enterprise Analytics API.